**Q: I'm a junior developer. My understanding is that Anthropic thinks someone like me can contribute to a modernization project with an AI tool even without knowing the codebase deeply. Is that what it says?**

Yes. Anthropic's Code Modernization Playbook says agentic coding tools like Claude Code enable newer developers to architect systems and perform modernizations without an expert-level understanding of the codebase. The claim is part of its recommendation to treat AI as a thought partner in architectural discussions rather than only as a code generator. According to the playbook, these tools show particular strength in teaching concepts, debugging complex issues and supporting long-form thinking about system design, and they walk developers through the reasoning behind architectural decisions.